**Q: I've been doing agent evals for a while, and passing end-to-end tasks doesn't prove a guardrail lives in code. Am I right that the single-agent-loop-kit example demands a separate check for the returns rule?**

You are. The support-desk example plan in Anthropic's single-agent-loop-kit repository set a hard requirement for folding the `returns` subagent into the main agent: the `create_return` tool must refuse ineligible orders in code, and this is checked by a direct tool call that bypasses the model. The path through the model is covered by t05 and t06, two of the end-to-end tasks in `evals/golden.jsonl`. The audit of 2026-10-08 had found that the limit "NEVER create a return unless eligible" was enforced only by the returns prompt, and that `backend.create_return` did not check it.